A drone-mapping company wants Claude to pause while aerial photos are stitched into a map, but never for more than ten minutes at a stretch. The developer assumed that the API would cut a long pause short.

Async tools on the Messages API handle the pause through the wait tool, which Claude calls when it has nothing else to do or say until a result arrives. Declare it in `tools` beside the ordinary custom tools, whose definitions don't change. In Python:

```python
tools = [
    {
        "name": "stitch_map",
        "description": "Stitch one survey's photos into a map. A run takes minutes.",
        "input_schema": {"type": "object", "properties": {"survey": {"type": "string"}}, "required": ["survey"]},
    },
    {"type": "wait_20261101", "name": "wait", "max_wait_seconds": 600},
]
```

The API tells Claude the `max_wait_seconds` value, but it measures no timeout. The company's own code has to end each wait by 600 seconds and answer the call. Async tools need no beta header of their own.